`room:read:admin`, Zoom's classic OAuth scope for viewing all users' Zoom Rooms information, lists several APIs that are absent from `room:master`, the scope for sub accounts' Zoom Rooms. Among them are Get Zoom Room sensor data, List all Zoom Room Tags, List released workspaces by timeout, the calendar service and calendar resource lookups, and the Zoom Rooms background image library APIs. Both lists are in the Zoom plugin's scopes reference in anthropics/knowledge-work-plugins.